# Decision Guide: Which Claude for Government Readiness Steps Need Anthropic?

Most checks on the tenant **Readiness** page in the Claude for Government tenant admin portal are cleared by the tenant administrator. Some depend on Anthropic. For a step that only Anthropic can perform, such as adding credits or reactivating an organization, contact your Anthropic representative to move it forward.

| What you see | What it means | Who acts |
| - | - | - |
| **Fund the billing account** is unfinished | No billing account linked to an active organization has a positive balance | Funding is arranged with Anthropic |
| **Configure the seat pool** is unfinished | No billing account has a seat pool yet | Anthropic configures the pool |
| A deactivated organization whose billing account is retired | It can't be reactivated yet | Anthropic assigns a new billing account first |

**Is the funding check open?** A positive balance counts only when the billing account is linked to an active organization. Ask your representative to arrange the funding.

**Is the seat pool check open?** The **Seats** page will have no seats on Anthropic-managed tiers for you to distribute until the pool exists. Users are not necessarily left without seats in the meantime. Organizations can still give their users seats on any self-managed seat tiers that they create themselves.

**Is an organization deactivated?** Readiness shows deactivated organizations along with their reactivation status. Reactivation is Anthropic's step. If the organization's billing account is retired, the order matters: Anthropic has to assign a new billing account, and only then can the organization be reactivated.